A platform engineer lets Claude Code work in auto mode on both Linux and Windows machines. He would like every shell command to get an automated check, not just the ones that look like they run arbitrary code, and he wants to know why a command was refused when that happens.

Claude Code 2.1.193 (June 25, 2026) addressed both wishes. It added the `autoMode.classifyAllShell` setting, which routes all Bash and PowerShell commands through the auto-mode classifier, the component that evaluates commands in auto mode. Without the setting, only commands matching arbitrary-code-execution patterns go through it.

The same release started showing the reason for an auto-mode denial in three places: the transcript, the denial toast, and the recent denials listed in `/permissions`. He enables `autoMode.classifyAllShell` and opens `/permissions` to read why a blocked command was denied.